The Claude Sonnet 5.6 migration guide covers moving to Claude Sonnet 5.6, one of the latest Claude models, from previous Claude versions. Within the Claude Platform documentation it is a separate entry, listed beside the guides for Claude Opus 5.6 and Claude Haiku 5.5 and the combined guide for Claude Fable 5.2 and Claude Mythos 5.2. Developers who use it can also review the Claude Platform release notes, which report API updates, and check the API overview for detailed specifications.